**If I set our Claude organization to "Block all mobile apps," I assume that also stops people from using Claude in their phone's browser and ends the push notifications. Correct?**

Neither assumption holds. The Mobile app restriction setting, available to Owners on Claude Team and Enterprise plans, controls whether members reach the organization from the Claude mobile apps. It doesn't affect Claude on the web, and that includes Claude opened in a phone's browser. Claude Desktop is unaffected as well. Push notifications may still arrive after you apply a restriction, so don't count on the setting to silence them.